**Self-test: match each request to an Anthropic tool**

Anthropic's official tooling for the Claude API falls into four kinds: the `ant` CLI, client SDKs, the `anthropics/anthropic` Terraform provider, and libraries and integrations. Three higher-level agent products exist beside them. Name the best fit for each request, then read the answers.

1. "Our Swift app should use Claude through Apple's `LanguageModelSession` API."
2. "Our code is written against the OpenAI SDK, and we want to try Claude through that surface."
3. "Workspaces and agents should be declared in code."
4. "A developer wants to hand a refactoring task to Claude."
5. "We want to build an agent and run it in our own process."
6. "We want an agent, and Anthropic should host it."

**Answers**

1. Apple Foundation Models, a Swift package made for `LanguageModelSession`.
2. OpenAI SDK compatibility. Answers 1 and 2 both come from the libraries and integrations, which expose Claude through another framework's API surface rather than the Messages API directly. They are not general-purpose Messages API clients. A team that needs such a client should pick a client SDK.
3. The `anthropics/anthropic` Terraform provider, which offers declarative management of Claude Platform resources, workspaces and agents among them.
4. Claude Code, the agentic coding tool for delegating coding tasks to Claude.
5. The Claude Agent SDK, whose agents run in a process you operate.
6. Claude Managed Agents, where agents run in Anthropic's managed infrastructure.